To keep a well-known employer or a tidy layout from outranking real experience, resumes can be scored with names, schools and formatting removed, so that only the described work is measured against the criteria. Candidates' identities return after the ranking is complete and not before. This is how the hiring-screener skill in Anthropic's small-business plugin instructs Claude to counter what it calls the prestige proxy, the tendency to reward signals that follow money and schooling rather than competence in the work.